**`app.callServerTool` and the approval prompt**

`app.callServerTool` is the MCP Apps SDK method that an MCP App's view (one rendered instance of its UI in Claude) uses to call tools on the app's own server. The user doesn't see the approval prompt for these calls. App tools behave differently: they are registered in the view for Claude to call, and Claude asks the user to approve each one before it runs unless a saved choice such as **Always allow** applies.